**`developer` versus `user` in self-hosted Claude Managed Agents**

`developer` and `user` have the same access to resources on a self-hosted Claude Managed Agents server. They differ if the server forwards session metadata to other services in request headers or agent tokens. A `developer` can set the forwarded keys to any value, whereas a `user` who sets one gets a `403`. Give `developer` only to people you trust to choose those values, and `user` to everyone else.